**A Verified plugin in Engineering and Code**

When Anthropic has verified the identity of a plugin's developer, the Claude marketplace shows Verified as that plugin's developer tier. Among the listings that carry this tier is a plugin filed under both the Engineering and Code categories, which supplies Claude with real-time code intelligence for Kotlin through kotlin-language-server. Its name in the marketplace is Kotlin LSP.